A plant's part-time purchasing clerk asks for supplier emails and expects to read them right away in the chat, not go hunting through a folder for saved files.

That is how the `supplier-quote-request` skill in the Claude for Manufacturing plugin is written. It tells Claude to emit each supplier draft in the reply itself, between its own delimiters. A copy saved to a file does not replace the one in the reply. A draft that is ready for the buyer to send looks like this:

```
=== SUPPLIER EMAIL — SENDABLE — VEND-5133 Example Plating ===
…
=== END ===
```

The opening line names the one supplier the email is for, and `=== END ===` closes it. Because each draft is its own block, the clerk can see where one supplier's email stops, and the skill's next instruction is to read each block alone for anything that must not go out.